**Q: I'm new to Claude Code and found `.claude.json` in my home folder. Is that just my settings.json under another name?**

It's a different file. `~/.claude.json` is where Claude Code keeps your account details, your MCP servers, and per-project state. MCP (Model Context Protocol) servers added at `user` or `local` scope are among the things it holds.

Your `settings.json` files and `.mcp.json` are separate files. That distinction matters when something goes wrong: with no file at `~/.claude.json`, Claude Code starts with default settings and none of what that file held, so you would add those MCP servers again with `claude mcp add`.